Verses for a greeting-card site come from code written for Claude Haiku 4.5. It uses two tricks: it types the first words of the model's reply itself ("Dear friend,") and it turns up a randomness setting so that no two cards match. Switched to Claude Haiku 5.5, the same requests return HTTP 400.

Both tricks are breaking changes. Writing the start of the assistant's turn is called assistant prefill, and Claude Haiku 5.5 returns a 400 for it. The randomness setting is a sampling parameter, and non-default values also return a 400.

Resetting the parameter to its default isn't always enough. On API version `2026-10-21`, sent as the header `anthropic-version: 2026-10-21`, any sampling parameter value is rejected. The developer should delete sampling parameters from the request and remove the prefilled assistant turn, asking for the opening words in the prompt instead.